The credentials check in the Video SDK Flutter preflight runbook, which ships in the Zoom plugin of anthropics/knowledge-work-plugins, covers three things. The Video SDK app credentials, meaning the SDK Key and Secret, are to be stored server-side. The session token is a JWT (JSON Web Token) that the backend generates. Finally, the session fields `sessionName`, `userName` and role type have to be resolved before the app joins a session.